**Can findings from the Claude Security GitHub Action show up as GitHub code scanning alerts?**

They can. Add `security-events: write` to `permissions`, plus `actions: read` in the scheduled workflow, and place two steps after the action step. The first reads the report directory from `$RUNNER_TEMP/claude-security-report-dir` to locate `CLAUDE-SECURITY-RESULTS.sarif`, and the second uploads that file. Both use `!cancelled()`, so they run even when the job fails on findings.

```yaml
      - name: Find the report
        id: claude-security-report
        # Runs even when the job fails on findings.
        if: ${{ !cancelled() }}
        run: |
          REPORT="$(cat "$RUNNER_TEMP/claude-security-report-dir" 2>/dev/null || true)"
          echo "sarif=${REPORT:+$REPORT/CLAUDE-SECURITY-RESULTS.sarif}" >> "$GITHUB_OUTPUT"

      - uses: github/codeql-action/upload-sarif@v4
        if: ${{ !cancelled() && steps.claude-security-report.outputs.sarif != '' }}
        with:
          sarif_file: ${{ steps.claude-security-report.outputs.sarif }}
```